**New admin here. Where would I actually see it if a CA was added to our MCP tunnel in Claude Enterprise?**

There are two places. A newly added certificate authority (CA) shows up on the tunnel's page in **Organization settings > Tunnels** (https://claude.ai/admin-settings/tunnels). It also shows up in the Compliance API, provided that API is turned on for your organization. Keep in mind how those records get to you: both pass through Anthropic's content delivery network (CDN). The CDN figures in the tunnel's threat model, because a compromised CDN can steal tunnel tokens in transit and add its own CA. Neither record arrives over a channel that avoids the CDN.